Haiku 4.5 with an Opus 4.6 advisor scored 41.2% on BrowseComp in an evaluation that Anthropic reported on April 9, 2026. That is more than double the 19.7% that Haiku 4.5 scored solo. In this arrangement, which Anthropic calls the advisor strategy, Haiku runs the task as the executor and consults Opus for guidance. The evaluation covered 1,266 problems with one attempt per problem, thinking turned off, and web search and web fetch tools available.